**Sending organization instructions to Claude Code without an approval prompt**

From Claude Code v2.1.260 onward, an organization can deliver written instructions for Claude in its server-managed settings without those instructions needing the user's security approval; earlier versions required it. The exemption exists because such text is guidance for Claude, with nothing for Claude Code to execute. Tool use stays controlled: when Claude acts on the instructions, Claude Code continues to check permissions for the tools involved. This managed CLAUDE.md is delivered under the `claudeMd` key.